**In Java I imported `EnforcedSpendLimitReachedException` from `com.anthropic.models`. The class for another Claude API error code isn't in that package. Does it exist?**

Each Claude API error code has its own class or constant, but they aren't guaranteed to share a home. `com.anthropic.models` holds the class for `enforced_spend_limit_reached`, and classes for other codes might sit in other namespaces. The same caution applies beyond Java. Since the class is named after its code, you can search the SDK's source code for that class name and see where it's declared. If you're unsure of the exact name, the doc comment on the method you're calling lists the class for each code it can return.